**I want everyone in my group to start their Claude Science chats from the same files and instructions. Also, there's a Project coordinator switch when I create a project. On or off?**

Share a project, and turn that switch off. On Team and Enterprise plans, open the project and select **Share**. Teammates can then start their own Claude Science chats from the project's files and instructions.

If you see a **Project coordinator** switch while creating a project you plan to share, it needs to be off, because Claude Science doesn't work with it in shared projects yet.

Projects added from the closed Claude Science desktop app can be shared the same way. Review their files beforehand, since teammates can see them.